A senior attorney at a media company worries that her CFO has begun skimming approval requests because so many arrive. She asks whether the drafting tool could quietly hold back the marginal ones. The escalation-flagger skill in Anthropic's commercial-legal plugin (claude-for-legal) tells Claude not to do that: an escalation is not to be suppressed on the ground that over-escalation might train approvers to skim.

The skill treats skimming as an approver-experience problem, and the fix belongs to the attorney, who adjusts the thresholds in the playbook kept in `~/.claude/plugins/config/claude-for-legal/commercial-legal/CLAUDE.md`. It is not something for the skill to solve by making its own subjective call on a term it is uncertain about. Uncertain terms continue to go up, with the uncertainty noted.